A billing skill at `acme/billing/refunds` and a support skill at `acme/support/refunds` can sit on the same Model Context Protocol server, each called `refunds`. Likewise, a nested skill and a top-level skill may share a name. Because such duplicates are possible, SEP-2640, the Final Skills Extension proposal created 2026-04-23, only recommends (SHOULD) unique names in a `skills/list` result and forbids host applications (MUST NOT) from relying on uniqueness.